While writing a handover note for a beekeeping-log assistant, the departing developer describes each Claude feature the app uses. For the running notes shown during hive-record lookups, one line is still open: how data handling is classified, and for which endpoint.

The running notes are progress updates, short messages Claude writes between tool calls. The app gets them from Claude Sonnet 5.5 by setting `thinking.display` to `"updates"` and sending the beta header `thinking-display-updates-2026-08-18`. Although in beta, progress updates are eligible for zero data retention. The applicable endpoint is `/v1/messages` used with `thinking`, which is the Messages API.

The eligibility carries one qualification that belongs in the note: restrictions apply to Covered Models. An accurate entry reads "eligible for zero data retention on `/v1/messages` with `thinking`, with restrictions for Covered Models."